Revoking the key that encrypts certain stored Claude data is something a Claude Enterprise organization can do when the key sits in its own cloud account. An organization that needs to know what a revocation covers will find the explanation in the CMEK docs. The abbreviation stands for customer-managed encryption keys, the feature that gives eligible Claude Enterprise organizations their own key for certain new data at rest.